In Claude Managed Agents, "async tools" is the session option that determines how an agent spends the time between making a tool call and getting its result. When a session has the option, the agent may pursue other work in that interval and can answer messages you send. When a session lacks it, the agent does nothing else until the results are in. The extra responsiveness has a possible price, since the option can add runtime and token cost.